A solutions architect reviewing a desk-booking integration noticed that many Zoom phone and room permissions come in a version ending in `:master`, and she wonders which desk-booking calls offer that version too. Among the Zoom Workspaces endpoints in the granular-scopes reference of the Zoom plugin (Anthropic's knowledge-work-plugins repository), only two list a `:master` OAuth scope. Update workspace settings is paired with `workspace:update:setting:admin` or `workspace:update:setting:master`. List workspace reservation questionnaires is paired with `workspace:read:reservation:admin` or `workspace:read:reservation:master`. Neither of these two lists a plain form without a suffix. All remaining Workspaces endpoints show either a plain scope alongside an `:admin` scope, or an `:admin` scope alone.